Owen is reading a 2024 script that sorts customer emails with Claude. Each request ends with a half-written reply, and the outputs are very brief. He cannot tell whether this was deliberate. The script uses two Claude API techniques described in the evaluation set of the Claude Cookbook guide "Retrieval augmented generation" (July 2, 2024), which dates from the Claude 3 model era. The first was pre-filling: placing text in the `content` field of an `assistant` message to guide or shape Claude's response. The second was the `max_tokens` parameter, which produced short responses by limiting the length of the output. So the half-written reply steered the answer and `max_tokens` capped its size. That description reflects July 2024 and Claude 3-era models.